During a deadline sprint, Wen switched Claude Code to its quicker option with `/fast`. On an older version, something went wrong partway through a session with no message at all, and only later did she discover that her usage credits had run out.

That option is fast mode, and the silent failure was addressed in Claude Code 2.1.221 (August 4, 2026). The release changed fast mode to report on the stream when usage credits run out mid-session, instead of failing silently.

On 2.1.221 or later, Wen learns about exhausted credits from the session's stream while she is working, so she does not have to guess at the cause. To confirm that her install includes the change, she runs:

```
claude --version
```